**Q: What was Binti planning to do next with Claude?**

At the time of Anthropic's case study, the child welfare technology company Binti planned to expand Claude's role across the entire child welfare continuum while keeping its commitment to human-led AI. The future applications it named included identifying kin who can support a child and helping families access critical resources, always with human judgment at the center. Felicia Curcuru, Binti's co-founder and CEO, said: "The positive response from social workers motivates us to develop more AI features that save time and reduce administrative work."